`social_login_succeeded` is an activity type that the Claude Compliance API returns from `GET /v1/compliance/activities`. It records that a user successfully signed in with a social identity provider, which is Google, Apple or Microsoft. The response object, `SocialLoginSucceeded`, names the provider in its `provider` field. That field takes one of four values: `"apple"`, `"google"`, `"microsoft"` or `"unspecified"`.